Five routes on Claude Models on Google Cloud (Anthropic managed) fall under the IAM permission `sessions.update`:

- `POST /v1/sessions/{session_id}`
- `POST /v1/sessions/{session_id}/events`
- `POST /v1/sessions/{session_id}/resources`
- `POST /v1/sessions/{session_id}/resources/{resource_id}`
- `DELETE /v1/sessions/{session_id}/resources/{resource_id}`

Together they update a session, send events to it, and add, change or remove its resources. The predefined roles `roles/claude.admin` (Admin) and `roles/claude.user` (User) include the permission, and `roles/claude.viewer` (Viewer) does not.